**Q: Does sec-default track `$.agent.call` too, or only the model's calls?**

It tracks both. Claude Code's built-in sec-default mod remembers the model's calls so that mods a person installed can't run them before they are allowed, and it remembers a plugin's `$.agent.call` the same way, from the `agent.call` event. For each maker it keeps the newest 256. A remembered agent call is matched against every person's mod except the plugin that made it. When the call is allowed, that allow clears and excuses that plugin's own calls alone. An agent call made under a tool's alias stays remembered until the person's next prompt.